An engineer at a furniture retailer set up a private connection between claude.ai and the store's inventory server during an early trial. It is now misbehaving, and he wonders whether the current repair steps cover such an old setup.

He first needs to know whether his MCP tunnel is a research preview tunnel. Its page in claude.ai tells him. Any one of three signs identifies it: a **Beta** badge, a **Beta token**, or no **Connect tokens** section at all.

For a research preview tunnel, the Claude Enterprise MCP tunnel troubleshooting instructions apply only on release 3.0.0 or later. If his install is at 3.0.0 or above, he can follow them. On an earlier release he has two options: follow the procedure for upgrading from research preview, or contact his Anthropic account team.